**My impression is that GitLab cared only about speed when it added AI, and that privacy was an afterthought. Is that fair?**

No, Anthropic's customer story on GitLab describes a different approach. Speed is at the core of GitLab's value proposition, but so is security. As a result, the company needed to balance the potential of AI with a privacy-first approach to embedding AI capabilities across its DevSecOps platform, which covers software development, deployment and security. The story frames the challenge as balancing innovation with stability, and it says that GitLab values Anthropic's commitment to transparency and privacy.